Reading the logs of her corporate egress proxy, network analyst Farah sees some connections from the self-hosted Agent Proxy's machine, such as GitHub and AWS, but not the requests that Claude Code sessions send to other hosts. She suspects a misconfiguration.

The split is expected. These connections follow `HTTPS_PROXY` and `NO_PROXY`:

* the Agent Proxy's own HTTPS calls to the Anthropic API
* its own calls to AWS
* its own calls to Google Cloud for its cloud identity and Secret Manager
* GitHub traffic that it relays

Other forwarded traffic, including Anthropic API calls from runners and sessions, and OAuth 2.0 token requests connect directly and ignore both variables. If Farah's egress proxy URL contains a password, it belongs in an `EnvironmentFile=` that only root can read, or in a Kubernetes Secret read with `secretKeyRef`.